makebox-ghl-ai-agents is a skill included with MakeBox for GoHighLevel, the Claude marketplace plugin that links Claude to the GoHighLevel CRM through MakeBox MCP. The skill inspects the GoHighLevel AI agents that are available, together with knowledge-base resources. Its listing describes the action as inspection, and it applies within an authorized GoHighLevel location.